**Approved access, but still not connected**

A developer at a university library built a catalog assistant for staff. He logs in on the campus sign-in page and approves access, but claude.ai doesn't show the connector as connected. The catalog's MCP server is reached through an MCP tunnel in Claude Enterprise, which lets Claude call servers on a private network.

His next step is to note the exact symptom and find it in the MCP tunnel sign-in troubleshooting entries. A working OAuth sign-in ends with a connected status, so its absence after approval means that something needs diagnosis.

Matching the symptom first is worthwhile because some corrections are disruptive. If the connector uses **Tunnel OAuth configuration**, the setting that holds the issuer and endpoint URLs, its values are fixed once an Owner adds it. Correcting one means removing the connector and adding it again, after which each member has to connect again.